Token counts for a library-catalog summarizer need to land in a weekly chart. The summarizer runs on Claude Models on Google Cloud (Anthropic managed), and the examples its developer has seen all send an Admin API key.

On this platform the call is made differently. Of the two endpoints in the legacy Usage and Cost API, only the usage endpoint (`/v1/organizations/usage_report/messages`) is available. The developer calls it through the organization-level base URL and authenticates with Google Cloud credentials, which take the place of the Admin API key. Access depends on the IAM role: `roles/claude.admin` is the only predefined role that allows this call, so another predefined role won't be enough. The cost endpoint isn't offered here; cost data comes from the Usage and Cost Analytics API (beta) or the Cost page in the Claude Console.